**A failure that was reported as a success**

Out of habit, Dmitri ends his failure branches with lines like `return "Booking failed"`. He maintains the tool that lets a coworking space's members reserve rooms through Claude, and he notices that these failed calls come back marked as successful.

That is how the MCP Python SDK treats a plain string: a message returned from a tool function counts as a successful result, whatever its words say. To mark the result as failed, the tool raises `ToolError`. Any MCP tool that changes data needs this real error for its failures, so Dmitri swaps each `return` for a `raise`:

```python
from mcp.server.mcpserver.exceptions import ToolError

if response.status_code == 404:
    raise ToolError(
        f"No room has the ID {room_id}. "
        "Call find_available_rooms to look up the room's ID."
    )
```

The text passed to `ToolError` also tells Claude what to do next.